**The feed told me that Priya requested some connector in claude.ai, but not which one. Where do I find out what people are asking for?**

That gap is expected: the Activity Feed's `admin_request_created` activity has the requesting member as its actor and doesn't name the connector. Use the Connectors API. The first call below returns one entry per connector that current members asked for, and the second returns one entry for each time a current member asked for a given one:

```http
GET /v1/organizations/connector_requests
GET /v1/organizations/connector_requests/{directory_connector_id}/requesters
```

`{directory_connector_id}` is the request's `directory_connector.id`. Send `anthropic-beta: ce-connectors-2026-09-16` on both, using a Compliance Access Key with `read:compliance_org_data` while the Compliance API is on. This API is in beta for Claude Enterprise organizations and excludes those with HIPAA readiness enabled.